**Q: I'm new here. I want Claude to query our own product database and hit a couple of our internal HTTP endpoints. Is there a built-in feature for that, or am I doing something unusual?**

That is the most common case on the Claude API, and the feature is user-defined tools. The vast majority of tool-use traffic consists of these tools calling into application-specific logic, such as database queries, HTTP calls, or file writes.

A user-defined tool puts three jobs on you. You write the schema that describes the operation, you run the code when Claude calls the tool, and you return the results. For your project, that could mean one tool for the product query and one for each endpoint, with your application performing the query or request each time Claude asks for it.